21 CFR 312.32(c)(1), quoted in the FDA clinical protocol template of Anthropic's clinical-trial-protocol skill, gives three examples of evidence suggesting a causal relationship between a drug and an adverse event. (A) is a single occurrence of an uncommon event known to be strongly associated with drug exposure, such as angioedema, hepatic injury or Stevens-Johnson Syndrome. (B) is one or more occurrences of an event not commonly associated with drug exposure but otherwise uncommon in the exposed population, such as tendon rupture. (C) is an aggregate analysis showing specific trial events occur more frequently in the drug treatment group than in a concurrent or historical control group.